**On-demand compaction with message threads?**

*I read that on-demand is the recommended compaction on the Claude API, so I planned to use it everywhere, including our integration built on message threads. Any catch?*

There is one: compaction on demand is not available with message threads. The recommendation is to use it wherever it is available, and threads fall outside that.

Compaction on demand is the beta feature, using header `compact-2026-09-04` and the top-level `compaction` parameter, in which you request a server-written summary of older turns and swap it in. For the threads integration, look at the Message threads topic under compaction at a token threshold, the other beta kind, where the API compacts once input tokens reach a trigger you set.